**`with_options(max_retries=100)` for tool answers**

`client.with_options(max_retries=100)` gives a Python SDK request extra retries. A client for a Claude Managed Agents session with async tools, where the agent keeps working while calls run, applies it when sending tool confirmations and tool results. The reason is that a waiting call goes on waiting until it has an answer. A small helper puts every reply through that path:

```python
def send(reply) -> None:
    client.with_options(max_retries=100).beta.sessions.events.send(session.id, events=[reply])
```